With the spring fundraising campaign over, Beatriz wants to tidy up her nonprofit's Claude workspace. She isn't sure whether old conversations vanish by themselves, or what goes away if she removes the whole campaign project.

In the unified Claude experience on Team plans, conversations are kept until the member deletes them. Conversations inside a project are deleted with the project once the user deletes it, and project memory is deleted when the project is deleted. Removing the campaign project therefore clears both its conversations and its memory, so Beatriz should first check whether she still needs anything in it.

Deletion finishes in the background. Anthropic may also retain content that its trust and safety systems have flagged, or content that it is required by law to keep.